A text block after the `tool_result` blocks is the non-beta place for the Claude Fable 5.1 batching nudge. The nudge is the sentence "First privately list what you need next; then request every item that doesn't depend on another's result in this one response." When a request does not use the `mid-conversation-system-clear-at-2026-08-21` beta, the sentence goes inside the same user message that returns the tool results, following those results. This placement replaces the turn-scoped system message (`clear_at: "next_user_message"`) that the beta provides.